What goes between the brackets in a group-by value like `tags.claude_project[cost_code]`? It is the tag's name as listed on the tags page under **Organization settings** in claude.ai, written in lowercase with every space replaced by an underscore. By that rule, a tag named **Client matter** would be `client_matter`, just as **Cost code** is `cost_code`. This string is the tag key, which Claude Enterprise organizations need for the beta reports by project tag in the Usage and Cost Analytics API.